An engineer writing instructions for a coding agent notices that its browser screenshots fail because nothing is being served yet. The Canopy build plan, in Anthropic's archived `riv2025-long-horizon-coding-agent-demo` repository, marks the order of operations as critical: the dev server must be running before Playwright can screenshot the app.

The plan tells the agent to start the server in the background first:

```bash
pnpm dev &
```

The agent then waits for Vite, the app's build tool and dev server, to be ready. The signal is output containing "VITE ready" or "Local: http://localhost:6174". Only after that does it use Playwright to take screenshots of `http://localhost:6174`. If Playwright fails to connect, the plan's advice is to check that the dev server is actually running.